A policy researcher feeds long reports to an agent and wants the conclusions available next week. His current plan is to archive the whole transcript and reload it, which would fill the next session's context window with material that was already digested.

The Claude API's memory tool (`memory_20250818`) fits better, because the agent saves what it learned as files and pulls them back on demand. It is client-side: Claude makes the tool calls and the researcher's application stores the files.

The Claude Cookbook context engineering notebook (March 20, 2026) shows the scale in one recorded run. In Session 1 the agent read four review documents of about 27,000 tokens each, covering C. elegans, mouse, killifish and yeast. It then used the memory `create` command to write one Markdown file, `/memories/aging_model_organisms_comparison.md`, of about 2,999 tokens. That single file carried the comparative findings forward.